A production planner assumes that nothing can be reported until someone wires the shop-floor system into Claude. In Step 3 of its `onboarding` skill, the Claude for Manufacturing plugin takes another starting point. The data foundation is not "connect to the MES", the plant's manufacturing execution system; it is a folder where the plant's existing scheduled exports already land. The skill tells Claude to list what is in that folder, infer what each file is from its headers, and have the user confirm each one. Claude also records the refresh cadence and coverage window per file. The inference alone is never accepted, and the skill gives the reason: a file identified wrong is worse than a file not identified, because it will be joined with the other data.